**`CLAUDE_CODE_NONSTREAMING_TIMEOUT_RETRIES`**

`CLAUDE_CODE_NONSTREAMING_TIMEOUT_RETRIES` limits how many times Claude Code re-sends a non-streaming request that times out. When the limit is reached, the request fails. A response from Claude that takes longer to generate than the timeout allows will time out again on every re-send, so a low number such as `0` makes it fail sooner. The variable is unset by default and requires Claude Code v2.1.285 or later.

```bash
export CLAUDE_CODE_NONSTREAMING_TIMEOUT_RETRIES=0
```